`first_recorded_at` is a required field in the quality register record of the claude-for-manufacturing plugin, part of the GitHub repository anthropics/claude-plugins-official. It is a timestamp with zone, written by the `ncr-writeup` skill, and its value is kept from the first write of the row rather than refreshed on later updates. Across all rows in the register, the oldest `first_recorded_at` supplies the date shown in the banner. The contract's sample row has:

```yaml
first_recorded_at: 2026-08-12T10:05:00-04:00
```